# How to Move a Claude Fable 5.1 Deployment to Another Platform

Claude Fable 5.1 is offered on seven platforms, and the string that identifies it changes on two of them. These steps cover the model ID and the lifecycle check that belongs in any relocation.

**Step 1. Find the ID for the destination.**

| Destination | ID to send |
| :-- | :-- |
| Amazon Bedrock | `anthropic.claude-fable-5-1` |
| Amazon Bedrock (bedrock-runtime) | `global.anthropic.claude-fable-5-1` |
| Claude API, Microsoft Foundry, Claude Platform on AWS | `claude-fable-5-1` |
| Claude Models on Google Cloud, Google managed or Anthropic managed | `claude-fable-5-1` |

**Step 2. Distinguish the AWS options.** Claude Platform on AWS takes the bare ID, with no prefix. The `anthropic.` and `global.anthropic.` prefixes appear only on the two Amazon Bedrock entries.

**Step 3. Look the ID up in one place.** A small Python helper keeps the exceptions visible:

```python
BEDROCK_IDS = {
    "bedrock": "anthropic.claude-fable-5-1",
    "bedrock-runtime": "global.anthropic.claude-fable-5-1",
}

def fable_5_1_id(platform):
    return BEDROCK_IDS.get(platform, "claude-fable-5-1")
```

The dictionary keys are labels of your own choosing.

**Step 4. Ask whether the model should change too.** Released on September 1, 2026, Claude Fable 5.1 now carries the status "Active (legacy)". It remains usable, yet Claude Fable 5.2 is the current Fable model, and Anthropic suggests considering a migration to it. A platform move already requires retesting, which makes it a convenient moment to try the newer model.

**Step 5. Record the horizon.** If you stay on Claude Fable 5.1, note in the runbook that it will not be retired before September 1, 2027.